**Reading and writing in UKG Bryte: a comparison**

The UKG Bryte plugin for Claude divides its capabilities into reading, which retrieves information from UKG, and writing, which submits something to it. The two sides differ widely in scope, as its Claude marketplace listing describes them.

| Capability | Subject | What it covers |
|---|---|---|
| Read | People | Employee directory, employment details, work locations, work email, reporting lines, team rosters and org charts |
| Read | Time off | Balances, accrual history and request status |
| Read | Time off, for managers | Team balances, requests and time-off schedules |
| Write | Time off | Submitting time-off requests, only after the user confirms the details |

Reading spans both people data and time-off data. Within time off, accrual history is the record of how a balance has built up, and request status shows where a time-off request stands. Managers have a team-level view as well, covering their team's balances, its requests and its time-off schedules.

Writing consists of a single listed action, the submission of time-off requests, and that action carries a condition: a request is submitted only once the user has confirmed its details. No write action is listed for people data such as reporting lines or work locations.

The plugin provides three tools, with these exact names:

```
run_read_tool
run_write_tool
search_tool
```